Sixteen pairs, 64 characters per key and 512 characters per value are the upper limits on the key-value data that can be attached to an agent credential vault through Terraform. The contents are arbitrary, and a sample pair sets `environment` to `"production"`. These limits belong to `metadata`, the optional Map of String argument on `anthropic_beta_vault` in the public beta Anthropic Terraform provider.